**Fixing Claude Tag silence in shared Slack channels**

Claude Tag, the Claude app in Slack, may not answer in two kinds of shared channel: a Slack Connect channel, shared with another company, and a channel shared across workspaces in an Enterprise Grid. In both cases, move the conversation to an internal channel that belongs to a single workspace, or to a DM, and mention Claude there. For Slack Connect you can also ask your admin to turn Claude on. One exception is a notice visible only to you that starts "Claude can't work with you in this conversation: it couldn't confirm", which your admin should investigate instead.